**Why an empty metric on the baseline breaks the report**

In a pairwise eval for a Claude app, variants are judged against a reference variant, the baseline. Leaving the comparative column blank for the baseline itself may look natural, but a primary metric absent from the reference variant breaks the eval report. The fix is to record the metric on every baseline row at its neutral value. For a win metric, that entry is `win = 0.5`.